# Worked Example: A Contact Picker in TypeScript

An MCP app is an MCP server that also serves interactive widgets. The `build-mcp-app` skill from Anthropic's `mcp-server-dev` plugin illustrates the wiring with a contact picker, which takes two separate registrations.

```typescript
import { McpServer } from "@modelcontextprotocol/sdk/server/mcp.js";
import { registerAppTool, registerAppResource, RESOURCE_MIME_TYPE }
  from "@modelcontextprotocol/ext-apps/server";
import { z } from "zod";

const server = new McpServer({ name: "contacts", version: "1.0.0" });

registerAppTool(server, "pick_contact", {
  description: "Open an interactive contact picker",
  annotations: { title: "Pick Contact", readOnlyHint: true },
  inputSchema: { filter: z.string().optional() },
  _meta: { ui: { resourceUri: "ui://widgets/contact-picker.html" } },
}, async ({ filter }) => {
  const contacts = await db.contacts.search(filter);
  return { content: [{ type: "text", text: JSON.stringify(contacts) }] };
});

registerAppResource(
  server,
  "Contact Picker",
  "ui://widgets/contact-picker.html",
  {},
  async () => ({
    contents: [{
      uri: "ui://widgets/contact-picker.html",
      mimeType: RESOURCE_MIME_TYPE,
      text: pickerHtml,
    }],
  }),
);
```

`registerAppTool` creates the half that returns data. Its handler sends back the contacts as JSON text and contains no HTML. The `resourceUri` key under `_meta.ui` tells the host which `ui://` resource to render for this tool's results.

`registerAppResource` creates the half that serves markup. Its callback returns `contents` holding a `uri`, a `mimeType` and the HTML string (`pickerHtml`) as `text`.

At run time, a call to `pick_contact` makes the host notice `resourceUri`, fetch the resource, render it in an iframe, and deliver the JSON to the widget through the `ontoolresult` event.

The two strings that identify the resource carry different weight. Using `ui://` is convention. The MIME type is mandatory: `RESOURCE_MIME_TYPE` equals `"text/html;profile=mcp-app"`, and it is how the host knows to produce an interactive iframe instead of displaying the HTML source.

If the widget also depended on a helper tool of its own, such as an image fetcher invoked through `callServerTool`, setting `visibility: ["app"]` in that tool's `_meta.ui` would hide it from Claude's tool list.